Diego, a freelance developer, set a ten-cent limit on a test run of his research agent. The run paused as expected, yet the report reads $0.12 of $0.10, and he is about to file a bug.

The overshoot is expected behavior for a Claude Managed Agents session budget, the enforced spend cap set with `budget` on `sessions.create` under the `managed-agents-2026-04-01` beta header. The cap is enforced between model requests. The request that crosses the line finishes, and then the session pauses with the stop reason `budget_reached`. As a result, the recorded `list_cost` (the token cost tracked at public list prices) can land slightly past `max_list_cost`, the configured cap.

Diego should size the cap with that one-request margin in mind. If a client has given him a firm spending figure, he sets `max_list_cost` somewhat below it, so that the final request has room to finish.